**I assumed the Claude Academy course on Amazon Bedrock was purely API plumbing, with nothing on how to write a good prompt. Am I wrong?**

You are. "Claude with Amazon Bedrock" has a dedicated part named "Prompt engineering". After an opening lesson with that same title, it gives one lesson to each of four techniques: being clear and direct, being specific, structuring a prompt with XML tags, and providing examples. The lesson titles to look for are "Being clear and direct", "Being specific", "Structure with XML tags" and "Providing examples". The part sits between prompt evaluations and tool use, and it finishes with a quiz on prompt engineering.